# Worked example: Audit Committee minutes drafted after the meeting

This hypothetical case follows the instructions of the board-minutes skill in the corporate-legal plugin of Anthropic's claude-for-legal repository.

An assistant corporate secretary types a request containing "committee minutes". That phrase is one of the skill's triggers, along with "board minutes", "draft minutes", "upcoming board meeting" and "written consent". Calendar detection of an upcoming board or committee event would also have triggered it.

Her calendar connector is authorized, so the skill has Claude search the next 30 days for keywords such as "Audit Committee", "Comp Committee", "Nom/Gov" and "Special Committee". Suppose nothing is scheduled in that period. The search then covers the previous 14 days, a fallback that exists because minutes are often drafted after the fact, and it finds an "Audit Committee" event held ten days earlier.

She reports that the CFO attended, that a lawyer from an outside firm was present throughout, and that the auditors joined for one agenda item only. The skill notes that management attendees, such as a CFO, CAO or CTO, are typically listed separately from directors, so the CFO goes apart from the directors. Outside counsel is recorded as a guest by name and firm. The auditors are guests too, as investment bankers or other advisors would be, and their attendance is noted as limited to the item they joined for.

Quorum, the attendance required for a valid meeting, is checked next. Claude is instructed to look for the requirement in the charter and bylaws. If the charter is silent, it researches the applicable state corporate law for the default rule for that entity type. In either case, the source and pinpoint of what was confirmed go into the drafting notes.